**Choosing a plugin layout for a small job**

Someone building a quick prototype, writing a utility that serves a single purpose, learning how Claude Code plugins are developed, or making an internal team tool with one specific function needs very little structure. For those four situations, the plugin-structure skill in Anthropic's plugin-dev plugin recommends a plugin with just one command and a manifest containing only a name. That recommendation appears in the example file `minimal-plugin.md`, and the layout it refers to is the minimal single-command pattern.